**Oops, I think I deleted the wrong telemetry destination in the Claude API. There's a trash or undo for this, right? Can I at least look it up to see how it was set up?**

There is no undo, and you can't look it up either. Deleting a telemetry destination with `DELETE /v1/organizations/telemetry_destinations/{destination_id}` in the Claude API is permanent: once deleted, the destination can't be read, it can't be listed, and it can't be restored. Its workspace list was deleted along with it, and the API has stopped sending spans there. If other destinations cover the same workspaces, those destinations are still receiving the workspaces' spans. For future deletions, confirm the `tdst_...` ID and note any settings you want to keep before sending the request.